**Our Claude Code reviews on GitHub Enterprise Server just hang and time out. Cloud sessions too. Where do I even start?**

Start with your firewall. When Code Review (Claude Code's automated pull request reviews) or Anthropic-hosted cloud sessions time out against a GitHub Enterprise Server (GHES) instance, confirm that the firewall in front of that instance allows inbound connections from Anthropic's outbound IP addresses. The direction matters: the connection originates at Anthropic and arrives at your self-managed GitHub host, so the rule to look for is an inbound one on your side. This check covers reviews and sessions that Anthropic hosts. A session in a self-hosted environment that can't clone calls for a different check, which is whether its runner can reach GHES. GHES support in Claude Code is available on Team and Enterprise plans.